**What happens to a departed developer's details in a Claude apps gateway?**

*After we deprovision a developer, does the Claude apps gateway hold their email for as long as it holds their spend numbers?*

Not by default. The gateway stores each developer's email, display name, and groups, which are PII, in `principal_emails` rows. Those rows have a last-seen TTL set by `identity_retention_days` in the `admin` block of `gateway.yaml`, with a default of `90`.

```yaml
admin:
  identity_retention_days: 90
```

Spend counters follow a separate field, `spend_retention_months`, which defaults to `13`. The identity window is shorter on purpose, so that a deprovisioned identity ages out while its spend counters remain.